**Q: I'm starting a cost pass on our Claude API prompts. My plan is to tighten every sentence first and worry about the instructions themselves later. Sensible order?**

Reverse it. Begin by auditing for instructions that trigger redundant actions, and trim words afterward. In benchmark measurements of cost-adding prompt patterns, "verify twice" and "be maximally thorough" together cost roughly twice as much as all the other measured patterns combined. The first caused duplicate lookups and re-deliberation, and the second caused unneeded tool calls.

Tightening sentences mostly removes inert text, which was measured as nearly free when prompt caching covers it. For each instruction, ask what extra lookup or tool call it could cause, then test removing the suspects against your eval's quality and cost numbers.